**Q: I chose our key under Encryption key and pressed Save. Now there's a checkbox. I thought Save was the end?**

One part remains. Attaching a customer-managed encryption key (CMEK) to a Claude Platform workspace has three parts in the Claude Console. First, select the workspace from the dropdown menu at the top of the Data retention page. Second, select the key under **Encryption key** and click **Save**. Third, tick the checkbox confirming that you have read the CMEK documentation, then click **Confirm**.

Recheck the workspace and the key before that last click. The attachment can't be undone, the key can't be removed or replaced, and Anthropic can't recover the protected data if the key is deleted. Organizations on legacy zero data retention have two additional steps.